An approval count earned against some other branch must not count as passing the default branch's required check. The pull request review crew in anthropics/claude-quickstarts (`pr-review-crew`) keeps the two apart. Only in a stack that GitHub itself keeps, with the default branch as its base, does the crew set `review-crew / people` on a layer, since the default branch's required checks cover every layer of such a stack. Every other pull request into a non-default branch gets its count on a check of its own, named `review-crew / people (stacked)`.